A person with their own way of drafting a memo or building a model can describe that method to Claude, and on the next occasion Claude follows it. Setting preferences like these is one of the features of Claude for Google Workspace, the add-on in beta that Anthropic offers for Docs, Sheets and Slides.